**Cache diagnostics reached general availability in Ruby**

Cache diagnostics went GA (generally available) in Anthropic's Ruby SDK on 2026-09-28. They appear in two places, `MessageCreateParams` and `Message`, under the name `diagnostics`. Developers who filter the Managed Agents events list received typed values for event types on the same date, and the set of thinking types grew to include `between_tools`. The release number was anthropic-sdk-ruby 1.74.0.